Asked who he wants to sell to, the owner of a commercial cleaning company answers without hesitation: "Bigger offices, anyone who cares about a job done right." He assumes this is the natural starting point for finding new business.

The lead-finder skill in Anthropic's Small Business plugin, which builds prospect lists, warns Claude against opening with that question. Its reasoning is that owners describe who they wish they sold to, while the data describes who actually pays. The two differ in a way that matters, and the skill says the gap "is usually the whole insight."

There is a practical cost as well. The skill's gotchas file gives this bad example:

```
Claude: "Who's your ideal customer?"
Owner:  "Mid-size commercial clients, really anyone who values quality."
```

An answer like that produces a search with no usable filters, so it cannot narrow the field of companies at all.